**Q: I'm new to Indonesian stocks and want to know who actually owns a company before I look deeper. Does Invezgo help Claude answer that?**

It does. Shareholder composition is one of the data categories that the Invezgo connector provides to Claude for stocks on the Indonesia Stock Exchange (IDX). Per its Claude marketplace listing, the category has four parts. The first is large owners at two thresholds, those holding above 1% and those holding above 5%. The others are KSEI ownership broken down by investor type, insider transactions and shareholder relationships. A sample question that the listing offers for this data is "Who are the biggest shareholders of BBRI?"